Find-and-replace failed Jun when he tried to upgrade his warehouse inventory assistant. Searching for the model name missed the typed constants in the code, and it changed strings in files that merely mentioned a model.

The `migrate` subcommand of the `claude-api` skill, run as `/claude-api migrate` in Claude Code, is built for this swap. It updates model IDs across all the languages the skill supports: Python, TypeScript, C#, Go, Java, PHP, Ruby and cURL. Typed SDK constants are included, as in a move from Claude Opus 4.8 to Claude Opus 5.5:

```text
Model.CLAUDE_OPUS_4_8 → Model.CLAUDE_OPUS_5_5
```

Before editing, the skill classifies each file as a caller, a model definer, or an opaque string reference. That step draws the distinction between kinds of file that Jun's text search lacked.